An engineering manager, tallying last quarter's outages for a report, searches Anthropic's oncall-kit GitHub repository and finds an incident thread dated 2026-06-15. She wonders whether it records something that really happened and whether she can cite it.

She should not cite it. The file `test-fixtures/corpus/threads/INC-2019.md` is a test fixture, meaning sample data, and its heading says so:

```
# INC-2019 — 2026-06-15 (FICTIONAL — test fixture)
```

The made-up thread follows one on-call engineer, Priya Shah, through an incident. An `mq-stall` alert fires, and she looks at the `mq.depth` panel, searches the coordinator logs and checks the releases feed for a recent deploy. She names lock contention as the root cause, restarts the coordinator and resolves the incident 23 minutes in, once metrics return to baseline. The engineer, the date and the incident details are all invented.